**Triggering Zoom Video SDK commands from a worker thread on Linux**

A thread that polls a server, or a handler serving HTTP requests, runs outside the GLib main thread, so it needs a safe route to the Zoom Video SDK command channel. The Zoom plugin's Linux example queues the send onto the main thread with `g_idle_add()`. Its demonstration loop retrieves data, skips empty results, sends the rest and pauses for 3 seconds before repeating. The method wrapping this scheduling is `CommandHandler::SendToAllFromBackground()`.

```cpp
std::string data = fetchDataFromServer();
if (!data.empty()) {
    // Thread-safe — schedules on GLib main thread
    cmdHandler->SendToAllFromBackground(data);
}
std::this_thread::sleep_for(std::chrono::seconds(3));
```